The webinar "How to control costs and show ROI for Claude Code on Google Cloud" proceeds in two steps. First, the presenters configure the Claude apps gateway on Google Cloud so that it governs spend and access. Second, they show how to take the data that the gateway produces and turn it into a business case, one that the webinar's description on claude.com says "holds up under scrutiny."